`CodeExecutionTool20260521` is the code execution tool class that goes with Agent Skills in the Anthropic C# SDK for the Claude API. The skills are listed as `SkillParams` entries in the `Skills` property of a `ContainerParams`:

```csharp
new ContainerParams
{
    Skills = [new SkillParams { ... }]
}
```

Agent Skills is non-beta, so these types are used with `client.Messages.*`. To get the output, call `client.Files.Download(fileId)` and then call `ReadAsStream()` on the response it returns.